Every Monday, a release manager named Tobias opens a coding session, pastes the same instructions, picks the same two repositories, and waits. He keeps the instructions in a text file so that he can repeat the ritual, and it gets skipped whenever he is away.

A Claude Code routine replaces the text file. A routine is a saved configuration in Claude Code on the web, the service at claude.ai/code that runs Claude Code sessions on Anthropic-managed cloud infrastructure. It bundles a prompt, one or more repositories, and connectors so that the work can run unattended. There are three ways for a routine to start: on a schedule, in response to GitHub events, or when called over HTTP. Tobias creates one at claude.ai/code/routines with his prompt and both repositories, and has it run on a schedule.